Later stages of Google Cloud customer-owned storage setup for Enterprise Frontier Safeguards (beta), such as activation, refer to your bucket by an identifier like `estrg_01SDCCSbTxrXDpWc1phhtcfK`. You obtain it by registering the bucket with a display name and four provider settings: the type `"gcp"`, the project number, the bucket name and the region. With the Anthropic Python SDK, that Admin API call is `client.beta.organization.external_storage.create()`, and the value arrives as the result's `id`.

```python
import anthropic

client = anthropic.Anthropic()

config = {
    "type": "gcp",
    "project_number": "123456789012",
    "bucket_name": "acme-safety-data",
    "region": "us-east5",
}

record = client.beta.organization.external_storage.create(
    display_name="Safety data bucket",
    provider_config=config,
)
storage_id = record.id
```